Shoppers in a furniture store's chat often type a correction, such as "actually, under $500", while the assistant is still working. The developer wants to pass that along, but at that moment Claude has a web search pending next to a stock check.

In the Claude Messages API, a server tool such as web search can wait while your code runs its own tools. Adding the shopper's text after the `tool_result` blocks would end Claude's turn early and fail with a 400 `invalid_request_error`.

Hold the new input instead. Continue the turn until a response's `stop_reason` is neither `tool_use` (Claude is calling a tool that you run) nor `pause_turn` (the server-tool loop reached its iteration limit). Then send the input as a new user message in the same `messages` list:

```json
{"role": "user", "content": "Actually, under $500"}
```